**Q: I work on multi-agent systems. What was the biggest technical gain Vambe got from Claude?**

The Claude Platform case study on Vambe, a Chilean conversational AI startup, names reliable AI-to-AI handoffs, where one agent hands off to another, as the most significant improvement. With Claude, multi-agent reliability rose to over 95%. The average number of agents per platform also grew, from 1.0 to 2.3. Co-founder Diego Chahuán summarized it by saying, "Claude turned our multi-agent architecture from a technical limitation into our main competitive advantage." The reliability figure is not assigned to one Claude version, though the case study mentions Sonnet 3.5 and Claude Opus 4.5 in describing Vambe's use of Claude.